**Progress updates: one block per request**

Progress updates are `tool_result` blocks with `"status": "running"` that carry partial output from an async tool call on the Claude API. None of them is free, since each one takes a request from the application and a response from Claude. The recommended practice is to gather whatever output the job produces between two requests and deliver it together in a single block.